`outlook_send_mail` is one of the tools shown in the settings of Claude's Microsoft 365 connector. It appears in the group labeled "Write/delete tools". The connector's write tools are what let Claude act in Microsoft 365, for example by sending email, and members can use them only after a Microsoft Entra administrator consents to the updated permission set and an admin turns them on for the organization.